**How to size a long-document job for Claude Opus 4.7**

These steps check whether a large input and a long response fit Claude Opus 4.7 before you send anything.

1. **Confirm the formats.** Opus 4.7 takes text and images and returns text.

2. **Estimate the input.** The context window, the amount of tokens the model can work with in a request, is 1M tokens. Opus 4.7 introduced the current tokenizer, which maps 1M tokens to about 555k words or 2.5M Unicode characters. Avoid the older ratio of about 750k words per 1M tokens, which applies only to models that predate Opus 4.7. A 111k-word manuscript is one fifth of 555k words, so it takes roughly 200k tokens on Opus 4.7.

3. **Estimate the output.** A response of up to 128K tokens fits the synchronous Messages API limit for Opus 4.7.

4. **Switch to batches for longer output.** For a response between 128K and 300k tokens, use the Message Batches API and send this beta header value:

```
output-300k-2026-03-24
```

The 300k limit is a beta feature, and it applies to batches rather than synchronous calls.

5. **Check support before changing models.** Besides Opus 4.7, the header raises the batch output limit to 300k tokens on Claude Opus 4.6, Opus 4.8, Opus 5, Opus 5.5, Sonnet 4.6, Sonnet 5, Sonnet 5.5 and Haiku 5.5. Compare any replacement model against that list if the job depends on 300k-token responses.